**Q: I assumed Pressmaster's gains were only about faster drafts, and that Claude was only used for the content. Is there more to it?**

There is more on both counts. Anthropic's case study on Pressmaster, a startup that turns the thinking of founders and executives into thought leadership content, lists results beyond speed. Users reported posts reaching hundreds of thousands of impressions, speaking invitations, and new business generated through their published perspectives. These outcomes are as reported by Pressmaster's users. Claude also figured in building the product itself: the case study says a growing share of the Pressmaster codebase was produced with Claude Code.